Numbers alone rarely end a pay discussion. An HR business partner at a retailer keeps hearing "why?" from managers: why a pay range aims at that market figure, why a benchmark differs, why one employee has a given target, why a gap shows between men's and women's pay in a category.

For people working in Claude, the Ravio MCP from the Claude marketplace has four explanation tools whose names line up with those questions:

```
explain_band_market_target
explain_benchmark_differential
explain_category_gender_pay_gap
explain_employee_target
```

In order, they name a band's market target, a benchmark differential, a category's gender pay gap and an employee's target. The Ravio MCP connects Claude to Ravio's compensation benchmarks alongside the company's own pay and salary bands, according to Ravio's listing. She needs a paid Ravio plan and an Admin, HR, Market Analyst, or Recruiter role on it.